Documents and images are uploaded to the Claude Files API and then mentioned in a message by ID, but they need different block types in Rust. A developer who has uploaded a photo and wants Claude to look at it reaches for the image block, which in the Anthropic Rust SDK is built with `ImageBlockParam::from_file_id`. Someone who has uploaded a PDF report needs the document block instead, built with `DocumentBlockParam::from_file_id`:

```rust
let file = client.files().upload(upload).await?;
let question = MessageParam::user([
    DocumentBlockParam::from_file_id(&file.id).into(),
    ContentBlockParam::text("Summarize this report."),
]);
```